**What an `academy_enrollment` leaves out**

The `academy_enrollment` object, the Admin API's record of one member in one Claude Academy course, carries no scores, no quiz attempts, no time spent, and no progress through the course's lessons. It does report the member, the course, a status such as `in_progress` or `completed`, timestamps, and when a badge was issued. An `in_progress` status shows that the member started a lesson or took a quiz, without saying how many lessons or what result.